In a code-review agent, recent turns survive each history summary, yet the reasoning in them sometimes stops verifying. The developer needs a checklist of what to inspect.

With Claude API on-demand compaction (beta `compact-2026-09-04`), the turns retained after the signed `compaction` block are the kept turns. Their thinking verifies only when three conditions all hold:

- The model now reading the conversation can read that thinking.
- Every compaction request made since the thinking was produced ran on a model with preserved thinking, the mechanism that checks replayed `thinking` blocks against the conversation before them.
- `system` and `tools` are still what the compaction request had. The exception is a tool marked `defer_loading: true` that nothing has referenced.

For this agent, that means confirming which model reads each turn, which model ran each summarizing call, and whether the prompt or tool list was rebuilt afterward.